# How to Write a Direct First Line for a Claude Prompt

The goal is to start strong: a clear, direct statement that contains an action verb and defines the task explicitly. Prompts to Claude that open this way give much better results from the outset. The steps below use examples from the Claude Academy course on Claude with Google Cloud's Vertex AI.

1. **Turn the question into an instruction.** Being direct means giving Claude instructions instead of asking questions. Suppose your draft reads "I was reading about renewable energy and geothermal energy sounds neat. What countries use it?" The direct form is "Identify three countries that use geothermal energy. Include generation stats for each."

2. **Put an action verb first.** "Write," "Create," and "Generate" are all direct action verbs that suit the opening position. The geothermal rewrite in step 1 starts with "Identify."

3. **Name the thing to create.** Take the line "Generate a one-day meal plan for an athlete that meets their dietary restrictions." After the verb "generate" gives the action, the words "meal plan" tell Claude what the output is.

4. **Add the key constraints.** The meal plan line carries three of them: the plan covers one day, it is for an athlete, and it has to meet that person's dietary restrictions.

5. **Read the finished line by itself.** In the meal plan sentence, the action, the output and the constraints are all visible immediately. Check whether your own opening makes those same three things just as easy to find.